At a local newsroom, an election-night helper fetches vote counts. One reply from `claude-opus-5-6` asks for two districts at once, and the developer plans to answer each lookup in its own follow-up message as it completes.

The Claude Messages API pattern is different. When a response contains several `tool_use` blocks, the code processes all of them and returns all the `tool_result` blocks together in one user message. Each result's `tool_use_id` matches the `id` of its own `tool_use` block. With `first` and `second` as the two blocks, the Python looks like this:

```python
messages.append({"role": "assistant", "content": response.content})
messages.append({"role": "user", "content": [
    {"type": "tool_result", "tool_use_id": first.id,
     "content": json.dumps(first_result)},
    {"type": "tool_result", "tool_use_id": second.id,
     "content": json.dumps(second_result)},
]})
```

The next request goes out only after both counts are in that single message.